`managed-agents-2026-04-01` is the main beta header for Claude Managed Agents, a beta feature of Claude Platform. It enables eleven areas of the API: Agents, Environments, Sessions, Events, Session Resources, Session Threads, Outcomes, Multiagent, Vaults, Credentials and Deployments. Memory Stores are not on that list, because memory store endpoints use a separate header, `agent-memory-2026-07-22`.